**I'm a contractor upgrading a client's app to `anthropic` 1.x (Python). One Bedrock worker has no region that I can find anywhere. What do I put?**

Don't pick one yourself. A Bedrock client without a region raises `ValueError` at construction on 1.x, and the fix is to supply the real region, either through `aws_region=` or through `AWS_REGION`. Since you can't determine it from the repo, list that call site in your handover as needing one of those two, and ask the app's owners.

Hardcoding `"us-east-1"` is tempting because 0.x fell back to it with a warning. It belongs in the code only if the owners confirm the worker was actually running on that implicit default. With that confirmation, this is correct:

```python
client = AnthropicBedrock(aws_region="us-east-1")
```